To keep the surviving installs working when one leaves a Claude Enterprise MCP tunnel, protect two groups of certificate authorities (CAs): those recorded for remaining installs or added hosts, and new ones they have yet to adopt. Revoking one in use breaks requests there instantly, and the failure lasts until you replace the CA or an Owner adds it back. Only the departing install's leftover fingerprints go to the Owner, who matches and revokes them under **Certificates**.